The Claude Academy prompt pattern for repurposing content in Claude.ai has four parts. It names the original piece, for instance a blog post about AI-powered marketing analytics. It lists the target formats: a LinkedIn carousel, a Twitter thread, an email nurture sequence of 5 emails, podcast talking points and an infographic outline. It asks that all content feel cohesive to the brand but fitting for each platform. Finally, it directs Claude to reference material, such as past work in a Google Drive folder named "Social", to learn the brand voice.